Rafael builds an ordering tool for an online shop and wants his gateway to route on three arguments: a warehouse ID (a whole number), an express flag (true or false) and an order weight (a decimal). He plans to mirror all three into HTTP headers.

The Model Context Protocol (MCP), specification version 2026-07-28, limits where the `x-mcp-header` annotation, which copies a parameter into an `Mcp-Param-{name}` header on Streamable HTTP, can go. It MUST only be applied to parameters of primitive type: integer, string or boolean. Type `number` is not permitted, so the decimal weight is out. The express flag qualifies as a boolean. The warehouse ID qualifies as an integer, provided its values stay within the IEEE754 double-precision safe range, −2^53+1 to 2^53−1.

The annotated properties MUST also be statically reachable from the root of the schema.